A theater manager scripts a program in Word format and wants three items lined up across one line, at left, middle and right, without building a table. Tab stops do this in the `docx` JavaScript library. They are defined on a Paragraph as a `tabStops` array of `{ type, position }` objects, and the text separates its segments with `\t`. The resume-generator demo's `docx-js.md` tutorial (anthropics/claude-agent-sdk-demos) gives this example:

```javascript
new Paragraph({
  tabStops: [
    { type: TabStopType.LEFT, position: TabStopPosition.MAX / 4 },
    { type: TabStopType.CENTER, position: TabStopPosition.MAX / 2 },
    { type: TabStopType.RIGHT, position: TabStopPosition.MAX * 3 / 4 }
  ],
  children: [new TextRun("Left\tCenter\tRight")]
})
```

Positions here are fractions of `TabStopPosition.MAX`. The tutorial lists four tab types: `LEFT`, `CENTER`, `RIGHT` and `DECIMAL`.